**Limits of the `Resource belongs to another organization` error**

`Resource belongs to another organization` is a message that the Anthropic Terraform provider can stop with after you switch organizations. It isn't guaranteed to appear. The other possibility is a plan that proposes creating a resource again. Applying such a plan has a lasting side effect: the original resource ends up outside Terraform. After an organization change, read the plan for re-creations before applying it.